Two colleagues have opposite problems. Arjun's new repo has no project instructions for Claude Code and he dreads the blank page. Lena's repo has a `CLAUDE.md` that many hands have edited, with references to deleted files and advice that disagrees with itself.

Arjun runs `/init`, which generates a starting `CLAUDE.md` from his codebase. From there his work is mostly removing lines, since Claude Code loads the file into every session.

Lena has two commands. `/doctor` suggests cuts for anything Claude can already work out from the code. `/doctor prompt-audit` looks for a different set of problems and flags instructions that:

- were written for older models
- point at files that no longer exist
- contradict each other

After trimming by hand, Arjun can run `/doctor` too, to catch lines he missed.